Claude for Word, Anthropic's add-in for Microsoft Word on Pro, Max, Team, and Enterprise plans, can edit text that a user has selected while preserving the surrounding styles, numbering, and formatting. It can also fill templates with drafted content. That drafted content inherits the heading styles and paragraph styles of the document, so the new material follows the formatting that the template already defines.